**Does the egress allowlist cover plugins?**

*We've set `allowedEgressHosts` and our tool policies in Claude Desktop on third-party (3P). I take it a plugin's hooks are held to those limits like everything else?*

They aren't. When a conversation loads a plugin, the plugin's hooks and mods receive prompts and tool results. A hook's command and a mod's code run on the device as the user, outside the sandbox. Neither `allowedEgressHosts` nor your tool policies apply to the requests that they make themselves.

That makes plugin hooks and mods a route by which conversation content can leave the device. By contrast, `allowedEgressHosts` lists the hosts that commands inside the sandbox can reach, and `toolPolicy`, together with the user's approvals, determines which connector tool calls are permitted.